**Reviewing a teammate's code for Claude batch results, I see `await` twice on one line. Is one of them redundant?**

Both belong there. In the Claude TypeScript SDK, `client.messages.batches.results(id)` is used in two steps. The inner `await` resolves the call itself. What it resolves to is an async iterable, a sequence whose items arrive asynchronously, and `for await` consumes it one result at a time:

```typescript
for await (const result of await client.messages.batches.results(
  messageBatch.id,
)) {
  console.log(`[${result.custom_id}] ${result.result.type}`);
}
```

In this Message Batches API snippet, `client` is a `new Anthropic()` instance and `messageBatch` is the object that `client.messages.batches.create()` returned. Leave the line as your teammate wrote it.